**Q: Okay, I have to ask. There's a command called /bro in the Unpaid Intern plugin. What on earth is that for?**

The /bro command asks for the previous answer to be explained again. The Unpaid Intern listing on the Claude marketplace describes it as "Re-explain the last answer like I got lost." If a response left you confused, /bro is the command that re-explains that last answer as though you had lost the thread. It is one of six commands shown in the listing for Unpaid Intern, alongside /briefing, /capture, /close, /connect and /debrief.